# Design note: a reasoning panel that survives a missing summary

**Scope.** A chat app calls Claude Opus 5.6 and Claude Sonnet 5.6 through the Claude API with `display: "summarized"`, which puts a summary of Claude's reasoning in each `thinking` block. A collapsible panel shows that summary.

**Waiting state.** On these two models, a streamed response goes through a period without text before the summary arrives in `thinking_delta` events. The panel therefore starts with a neutral placeholder. The answer area needs no special treatment, because the remainder of the response, progress updates included, streams as it normally does. If the product later needs to say what Claude is working on during the wait, the request should switch to `display: "titles"`, which returns thinking titles in place of summaries.

**Interrupted reasoning.** Both models deliver the summary after the block's reasoning is complete. A refusal, an error, or a limit such as `max_tokens` that ends the reasoning early leaves the block without one. The app's non-streaming batch of background calls is exposed to the same outcome as its streaming calls, so both code paths share the handling.

**Normal endings.** A clean finish does not guarantee a summary either. The renderer treats an empty `thinking` field as a valid result on every response and hides the panel when there is nothing to show.

**History.** What the panel shows has no bearing on what the app stores. A block's `signature` holds the full thinking in encrypted form, and any block that has one is sent back as usual, even with empty text.